**Q: I added `output-300k-2026-03-24` to my Claude Opus 5.6 batch request and set `max_tokens` to 150,000. It errors. Did I mistype the header?**

A: The header is spelled correctly, but extended batch output isn't available on Claude Opus 5.6. A batch request to that model with `max_tokens` above 128,000 returns an error even when the `output-300k-2026-03-24` beta header is present. Lower the value to 128,000 or less. The field is `maxTokens` in Java and PHP, and `MaxTokens` in C# and Go.

If you copied the setup from Claude Opus 5.5, 5, 4.8, 4.7 or 4.6, or from Claude Sonnet 5.5 or 5, that explains the expectation: on those models the header raises the cap to 300,000.